**TestDino documentation and support**

TestDino, whose plugins connect Playwright, CI/CD and AI coding agents to test data, keeps its documentation at docs.testdino.com. A separate guide to the remote MCP server, the hosted service that AI agents connect to, is at docs.testdino.com/mcp/remote. For support, the TestDino Plugins README gives the email address support@testdino.com alongside the documentation link.